Claude can act as an agent on longer tasks when someone gives it a goal, according to Anthropic's guide "The AI investment firm," which covers this under "Claude and Claude Enterprise." The guide's two examples are the overnight earnings run and a due-diligence questionnaire. While working across files and the browser, Claude shows each step it takes, and it can also run tasks on a schedule.